Which Claude models can a fitness-coaching app pick from if it lives on Amazon Bedrock (bedrock-runtime) and needs months of workout chat squeezed down, with this week's check-ins left as typed? The matching feature is keep-tail compaction, where older turns become a summary and recent turns are sent verbatim behind it. On bedrock-runtime it is in beta through the InvokeModel API, with the beta `compact-2026-09-04` placed in the request body. Sixteen models are supported there:

- Fable: Claude Fable 5.2, 5.1 and 5
- Mythos: Claude Mythos 5.2 and 5.1
- Opus: Claude Opus 5.6, 5.5, 5, 4.8, 4.7 and 4.6
- Sonnet: Claude Sonnet 5.6, 5.5, 5 and 4.6
- Haiku: Claude Haiku 5.5

Claude Mythos 5 is not among them, although the separate Amazon Bedrock listing includes it. Claude Mythos Preview is absent too.